**Writing my own language server for a Claude Code plugin. Where should its log lines go, and is there a cap on message size?**

Write logs to stderr and keep them off stdout. Claude Code treats everything an LSP server writes to stdout as protocol messages, so that stream has no room for startup banners or debug prints.

Size limits apply to those messages as well. Claude Code accepts message headers of up to 64 KiB and a message body of up to 32 MiB. A server that goes over either limit, or that puts non-protocol output on stdout, gets disconnected, so route every print and logger in your server to stderr before you load the plugin.